The "Sync" button under Directory sync (SCIM), found in Claude Enterprise at Organization settings → Organization and access, triggers an on-demand directory sync. It is useful after group changes, particularly with Microsoft Entra, whose SCIM changes otherwise sync about every 40 minutes. Clicking it can start a big sync, so the operation may be slow.